I heard finance was the first non-engineering group at Mercado Libre to pick up Claude. True? And what did they do with it?

That's correct. When Mercado Libre extended Claude beyond its engineers, finance went first. Anthropic's case study reports that within a month most of the finance team had adopted Claude Cowork. They used shared skills to generate branded presentations in minutes, a job that used to take several people hours a week.